**Downloading a skill version as a zip archive (Claude API beta)**

A zip archive of one skill version's content is what the Claude API beta sends back for this request:

```
GET /v1/skills/{skill_id}/versions/{version}/content
```

Its name is Download Skill Version Content. Dropping `/content` leaves `/v1/skills/{skill_id}/versions/{version}`, where GET reads the version and DELETE removes it (Get Skill Version and Delete Skill Version). One level higher, `/v1/skills/{skill_id}/versions` accepts POST to add a version and GET to list them, under the names Create Skill Version and List Skill Versions.